**Q: Can I flip the streaming switch first and tidy up timeouts later? Self-hosted Claude Managed Agents, and I'm in a hurry.**

Flip it last. The setting is `inference.gateway.streaming`, and you set it to `false` and apply the change only after two other steps.

Begin by raising the read timeouts of your model gateway and its proxies to match `limits.model_call_timeout` (20 minutes by default). Without streaming, short read timeouts are what make long replies fail.

Next, get the server onto the `gateway` provider if it uses another one. Before switching, remove any settings that `gateway` doesn't accept, `inference.model_fallback` for example, or the server won't start.

With both steps done, set `inference.gateway.streaming` to `false` and apply it.